An uncompacted history after an Anthropic Python SDK tool runner run has several possible causes. The API may have returned no summary; the runner then logs a warning and keeps the history. You may have left the loop with `break`, or the run hit `max_iterations`. The final turn may have been cut short (`stop_reason == "max_tokens"`, say) with tool results never sent, or, with the resumption beta, its last complete block was thinking or a server tool's call or result; both skip the compaction with a warning. These cases apply to compactions scheduled by `compact_before_next_turn()` under the `compact-2026-09-04` beta.